`system-openssh` is the `sshTransport` value that makes Claude Desktop use the OpenSSH client for every host in SSH remote sessions. If a bootstrap server's response sets it for Windows devices, put the same value in the registry as well. The registry copy applies when the bootstrap configuration hasn't loaded yet at launch, a temporary case in which the app otherwise uses its built-in SSH client.